**Checklist for reviewing a Zoom Client View join**

This checklist is for developers examining code that joins a meeting with Client View, the callback-based, full-page mode of the Zoom Meeting SDK for Web. It draws on the zoom-meeting-sdk-web skill in the partner-built Zoom plugin of Anthropic's knowledge-work-plugins repository.

*Order of calls.* Confirm that the three stages run in sequence: the signature is fetched from the backend, `init()` sets up the SDK, and `join()` enters the meeting. Each of the two calls signals its result through success and error callbacks or a resolved Promise, so check that the Client View `error` callbacks log what they receive.

*Spelling of the password parameter.* `ZoomMtg.join()` expects `passWord`, with a capital W. The lowercase `password` belongs to Component View, the SDK's embeddable mode.

*Starting a meeting.* Starting requires the host's ZAK token, passed as `zak`.

*Registration.* Where registration is required, the registration token goes in `tk`.

*Meeting ownership.* Ask whether the meeting lies outside the app's own account. A notice in the skill labeled March 2026 states that such joins will require an App Privilege Token (OBF) or a ZAK token. The App Privilege Token is passed as `obfToken`.

*Connection state.* Subscribe to `onMeetingStatus` to see how far the join gets. Its `data.status` is 1 while connecting, 2 once connected, 3 when disconnected and 4 while reconnecting.

```javascript
ZoomMtg.inMeetingServiceListener('onMeetingStatus', (data) => {
  console.log('Meeting status:', data.status);
});
```